**For a Zoom App's client ID and client secret, I just generate random strings myself, don't I?**

No. The Zoom plugin's in-meeting apps guide, part of the anthropics/knowledge-work-plugins repository, says that both `ZOOM_APP_CLIENT_ID` and `ZOOM_APP_CLIENT_SECRET` take their values from the Zoom Marketplace App Credentials. You copy them from there into your environment and don't make them up. The variable that the guide does describe as a random string is a different one, `SESSION_SECRET`, which is used for cookie signing and is easy to mix up with the client secret because of its name.